**New to healthcare work. What counts as PHI, and where would it show up in my Claude API requests? Just the prompt text?**

Protected health information (PHI) includes any health information that is individually identifiable, and it reaches beyond the prompt. On the Claude API it typically turns up in three places. The first is message content, which includes Claude's responses as well as your prompts. The second is attached files, such as images and PDFs. The third, easy to overlook, is the file names or metadata associated with message content. When you review your integration for PHI, inspect all three.